Claude Tag Bundles are named sets of access, with optional instructions, that are attached to Slack channels or workspaces. They fit four situations: Claude should have identical access in several channels or throughout a workspace, teams are granted their tools from a pipeline, access given to a channel or workspace has to be withdrawn, or the instructions for a set of tools need an update. The Claude Tag API that manages them is in beta and limited to Claude Enterprise organizations.